An explicit breakpoint on the system prompt pairs with automatic caching of the conversation in the Claude Messages API. `system` is sent as an array whose text block carries its own `cache_control`, and a second `cache_control` goes at the top level:

```json
{
  "model": "claude-opus-5-6",
  "max_tokens": 1024,
  "cache_control": { "type": "ephemeral" },
  "system": [
    {
      "type": "text",
      "text": "You are a helpful assistant.",
      "cache_control": { "type": "ephemeral" }
    }
  ],
  "messages": [{ "role": "user", "content": "Summarize chapter two." }]
}
```

The automatic breakpoint uses one of the 4 slots. Amazon Bedrock (`bedrock-runtime`) rejects the top-level field.